Twelve Agent Skills for writing Telegram posts come bundled in one Claude marketplace plugin. The set addresses briefs for channels and groups, announcements, polls, offers and pinned guides. It also reaches message formatting, media posts, link digests, discussion prompts, moderation notices, corrections, and handoffs that are ready for approval. The plugin that carries all 12 is called Telegram Posts Skills - Automations.app, and its listing describes the skills as "practical".